The Usage and Cost Analytics API is Claude Platform's beta API for usage and cost reports, and it is the one to use for new integrations. Compared with the legacy Usage and Cost API (`/v1/organizations/usage_report/messages` and `/v1/organizations/cost_report`), it offers more dimensions for grouping and filtering. An integration already built on the legacy API, which is supported for Claude Console organizations, can be migrated to it.